**Q: I've built RAG pipelines before, but I'm curious how the Claude Pinecone cookbook orders its final prompt. Question first or documents first?**

Documents first. The answer prompt in the Claude Cookbook's Pinecone retrieval-augmented generation (RAG) tutorial, published February 18, 2024 and written for claude-2.1, opens with the formatted search results. It then tells Claude to answer using the results inside the `<search_results></search_results>` tags and gives the user's question inside `<question></question>` tags. In Python:

```python
def create_answer_prompt(results_list, question):
    return f"""\n\nHuman: {format_results(results_list)} Using the search results provided within the <search_results></search_results> tags, please answer the following question <question>{question}</question>. Do not reference the search results in your answer.\n\nAssistant:"""
```

`format_results` is the tutorial's helper that wraps each retrieved product description in `<item>` and `<page_content>` tags inside `<search_results>`.